A startup sells a code-migration tool, and its Java provisioning job has to set up a cloud workspace for an AI agent programmatically, with network access kept limited but package installs allowed.

In Claude Managed Agents (beta), that workspace definition is an environment. The Anthropic Java SDK creates one through `client.beta().environments().create`, with three nested builders:

```java
var environment = client.beta().environments().create(EnvironmentCreateParams.builder()
    .name("my-dev-env")
    .config(BetaCloudConfigParams.builder()
        .networking(BetaLimitedNetworkParams.builder()
            .allowPackageManagers(true)
            .allowMcpServers(true)
            .build())
        .build())
    .build());
```

`EnvironmentCreateParams` is the outer layer and carries the name and the config. `BetaCloudConfigParams` supplies the cloud configuration, and `BetaLimitedNetworkParams` describes limited networking, here with package managers and MCP servers both allowed. Every builder ends with its own `.build()`. In-code creation like this suits cases that must be programmatic. The recommended route otherwise is to define environments as version-controlled files synced with `ant apply` from the Anthropic CLI.